When a setup command for linking a Google Cloud project in the Verification Portal for Claude Platform is refused over who may receive a role, take the problem to your Google Cloud organization admins. They need to let the project grant a role to Anthropic's verifier service account, which appears in the command, after which you rerun it. The obstacle is domain-restricted sharing, a policy under which only the organization's own members can get IAM grants. Its error reads either “not in permitted organization” or “do not belong to a permitted customer”.